**Compression artifacts in images sent to the Claude API**

Compression artifacts are the flaws that lossy formats such as JPEG and lossy-mode WebP can introduce. They can harm the performance of Claude models, including Claude Opus 5.6, and the danger grows when an image is compressed several times. Heavy JPEG compression, for instance, can leave text difficult to read. The upside of these formats is a smaller request and potentially lower latency. To confirm that the settings suit the task, look at the exact images that go to the API.